Getting your code, the Anthropic SDK and the Claude API to appear as parent, child and grandchild in one OpenTelemetry trace depends on a few things. The SDK call happens while your span is open. Every span involved is delivered to one observability platform. The application can write W3C trace context: if it uses a different propagator such as B3, the W3C trace context propagator is added too, since the SDK relies on the application's propagator to produce the `traceparent` header. The SDK feature to set up for this is SDK tracing.